**Searching, fetching the CapabilityStatement and submitting Bundles in FHIR**

Search results from a FHIR API arrive as a Bundle with `type: "searchset"`, in response to `GET /[ResourceType]?param=value`. A client that wants the CapabilityStatement requests `GET /metadata`. Submitting a Bundle as a transaction or a batch is done with `POST /`, at the root of the API. The fhir-developer skill, which belongs to Anthropic's Claude for Healthcare plugin, lists these three among its RESTful endpoints.